Since Compliance API responses count as untrusted until verified, a verifier cannot let the API tell it which log a checkpoint belongs to. It works out the expected identifier locally by placing the organization UUID after `axt.anthropic.com/`. When a checkpoint (a signed commitment to the log's contents) arrives, its first line is matched against that identifier at the byte level, and any difference ends processing of that checkpoint ahead of signature verification. In Anthropic's beta Access Transparency transparency log, this self-derived string is called the origin.